**I'm writing a parser for the workspace rate limits response. What does each element of `data` represent, and which fields does it carry?**

In the Claude API's List Workspace Rate Limits response, `data` is an array of WorkspaceRateLimit objects, and each one stands for a rate-limit group. Normally there is one entry per group that has at least one workspace-level override. With `include_inherited` set to `true`, there is one entry per group the workspace can see that has organization-level limits.

Every entry has six fields:

- `type`: always `workspace_rate_limit`
- `group`: the rate-limit group the limits apply to
- `limits`: the limiter values for that group
- `models`: model names, or `null` when `group.type` is not `"model_group"`
- `rate_limit_id`: the `id` of the organization's RateLimit entry
- `workspace_id`: the ID of the workspace